QA at a co-working desk-reservation app files a bug: five minutes after a test member's Claude account was disconnected, a token the app holds for that member still counts as valid.

This matches how signing in with Claude (beta) works. The disconnected link is a sign-in connection, and ending it affects the three tokens on different schedules. The refresh token stops working at once. The access token stops working within a few minutes. The ID token isn't invalidated and stays valid until it expires, 10 minutes after it was issued. A recently issued ID token can therefore outlast the unlink by several minutes, which fits the report. The timing is identical whether the developer unlinks or the member does, so repeating the test from the member's side gives the same result.